Less than 18 minutes separated a bug screenshot from a reviewed and merged fix at Firecrawl on September 15. The image, which cofounder Eric Ciarla shared in #ai-engineers on Slack, showed divider lines running into the navigation. A pull request appeared after 9 minutes 30 seconds with 127 unit tests passing, once four settings cards had been identified as the cause. Anthropic's case study reports that Ciarla got this result by tagging @Claude through Claude Tag, Anthropic's agent for team channels, and then did the review and merge himself.